Last month a backend developer at a game studio watched a release fail with nobody sure how to undo it. He wants the way back decided in advance. The example deployment-orchestrator agent, found in the sample `enterprise-devops` Claude Code plugin in the plugin-structure skill of Anthropic's plugin-dev plugin, builds that into its first phase. Its Planning phase has four steps:

```markdown
1. **Planning Phase**
   - Analyze deployment requirements
   - Identify service dependencies
   - Generate deployment plan
   - Calculate rollback strategy
```

Because Planning comes first in the agent's five-phase process, ahead of Validation and Execution, the rollback strategy is worked out before anything is deployed. The same phase also settles what the deployment requires, which services depend on which, and the plan itself.